**Q: Our release bot posts "live!" whenever the plugin version upload returns an object. A colleague thinks that announcement can be wrong. What should the bot test?**

Your colleague is right: a returned version has been stored, which does not establish that members are served it. In the Claude Enterprise Plugins API, read the plugin after the upload and compare its `served_version_id` with the `id` from the create-version response. A match means your version is the served one.

With the Anthropic Python SDK:

```python
client = anthropic.Anthropic()
plugin_id = "plugin_01Hq3vX8kZcN2mB7pR4tY9wL"

with open("dist/sales-toolkit.zip", "rb") as archive:
    version = client.organization.plugins.versions.create(
        plugin_id,
        files=[archive],
        release_notes="Adds the call-prep command.",
    )

plugin = client.organization.plugins.retrieve(plugin_id)
is_served = plugin.served_version_id == version.id
```

A mismatch is expected on a pinned plugin, where uploads wait until someone chooses them. It can also happen, rarely, on an unpinned plugin.